Marisol runs operations for a small translation agency. She wants to write down the way her team formats client deliverables so that Claude can reuse it, then refine that write-up over time and find out whether it does its job. She is hoping one tool covers all three stages.

The skill-creator plugin is meant for that range of work. It lives in the `plugins/skill-creator` folder of Anthropic's GitHub repository anthropics/claude-plugins-official, and its stated purpose is to "Create new skills, improve existing skills, and measure skill performance." Those three jobs match her plan: make the skill, revise it later, and measure how it performs.

To find it, she opens anthropics/claude-plugins-official on GitHub and goes to `plugins/skill-creator`. The repository's `/plugins` directory holds internal plugins developed and maintained by Anthropic, so skill-creator is one of Anthropic's own.